**`serviceAccounts.workspaces.list` and `add` (Anthropic TypeScript SDK, beta)**

`client.beta.organization.serviceAccounts.workspaces` manages a service account's workspace memberships. Calling `list` sends GET /v1/organizations/service_accounts/{service_account_id}/workspaces and returns a `BetaServiceAccountWorkspaceMembersPageCursor`. Calling `add` sends POST to the same path and returns a `BetaServiceAccountWorkspaceMember`. For these two beta methods the first argument is `serviceAccountID`, and the second is an object of request parameters.

```ts
client.beta.organization.serviceAccounts.workspaces.list(serviceAccountID, { ...params });
client.beta.organization.serviceAccounts.workspaces.add(serviceAccountID, { ...params });
```